Match results against Anthropic's zero data retention (ZDR) eligibility list depend on who holds the agreement with the platform, meaning the company serving Claude to the customer ("end customer"). When the domain matches, the customer is eligible if the list's legal name is the company with that agreement, and otherwise isn't eligible through the list. When only the legal name matches, eligibility follows after verifying that it's the same company. With no match, the list gives no eligibility, though the platform can still apply any criteria that Anthropic approved in writing.